**Worked Example: A Membership Site That Bills Through GoCardless**

Suppose a developer is building a membership website and has chosen GoCardless for payments. The developer adds the GoCardless plugin from the Claude marketplace on claude.com, whose listing also calls it "the GoCardless MCP". The project can be divided according to the uses that the listing names.

1. **Integration code.** The site first needs code that works with the GoCardless payment API, and generating integration code is one of the plugin's listed uses.
2. **A payment page.** New members need somewhere to pay, so the developer asks Claude for help setting up a payment page.
3. **Recurring billing.** Memberships are charged repeatedly, which falls under the plugin's use for handling recurring billing.
4. **Errors and security.** Before finishing, the developer asks how to follow best practices for error handling and security, the last use on the list.

The plugin's listing also states what the GoCardless MCP knows. By its account, the MCP provides comprehensive knowledge of four things: API endpoints, integration patterns, webhooks, and code samples. That knowledge is said to span "all supported languages." A question from this developer about a GoCardless endpoint, about webhooks, or about a code sample would therefore fall within the subjects that the listing names.

Throughout the project, the guidance reaches the developer directly from Claude, and the listing describes it as context-aware.